**Q: Upgrading a Zoom SDK. What do I look at first?**

Open the official Zoom changelog at https://developers.zoom.us/changelog/. The SDK Upgrade Guide in the partner-built Zoom plugin, part of Anthropic's knowledge-work-plugins repository, says to always check it before any upgrade. According to the guide, the changelog holds four kinds of information:

- the latest SDK versions and their release dates
- breaking changes and deprecations
- new features and improvements
- bug fixes and security patches

The guide also lists product-specific pages: https://developers.zoom.us/changelog/meeting-sdk/ for the Meeting SDK and https://developers.zoom.us/changelog/video-sdk/ for the Video SDK. It marks the main changelog as the one to check first.